What If the Steward Built This is a plugin listed in the Claude marketplace on claude.com. Its maker is credited as Lex from SigmaStudioz. The listing shows a single included component, a skill whose name is the plugin's title in lowercase with hyphens: `what-if-the-steward-built-this`. The marketplace page offers an "Add to Claude" link for the plugin.